**Acceptance criteria: result placement after a discarded response**

*Feature:* async tools on the Claude Messages API. *Background:* a response from Claude was left out of `messages`, so the last `user` message is still the final entry. It may contain one result per call. A *first running result* is the immediate `status: "running"` answer to a call, and a *progress update* is a later running result.

**1. No block yet**
Given no result for the call in the message, when a running or final result arrives, then it is added.

**2. First running result, final arrives**
Given "Reindex job 5 started, still running", when the job ends, then the block is replaced by the final result alone, and the result still names job 5.
*Reason:* the API would accept both texts in one block, but "still running" can lead Claude to call the wait tool (`wait`) and not report the outcome.

**3. First running result, running arrives**
Given the same block, when interim output arrives, then the block is unchanged and the output is withheld. It goes into the final result, or, if it's needed sooner, the request is sent again and the output follows Claude's response as a late result.

**4. Progress update, either kind arrives**
Given "2 of 6 shards so far", when a new result arrives, then one block carries both outputs and the new `status`. Without the merge, the update's output is lost.

```json
{ "type": "tool_result", "tool_use_id": "toolu_05", "status": "running", "content": "2 of 6 shards so far. Shard 3 done." }
```

*Reason:* the API tells Claude a late result's `status`, so "so far" can stay.

**5. Other blocks**
In every case they remain, including a wait call's answer.

*Caveat:* requests that send `thread` have their own rule, which must be checked before an earlier message changes.